A manufacturing engineer doubts the machining time behind a quote and asks where the hours for each operation came from.

The quote-build skill in Claude for Manufacturing records this in the hours-basis table on the internal sheet. Hours come from a ladder whose rungs are current routing, closed-job actuals, the confirmed design and first principles. For each operation the table lists the rung, path, cutting-data basis, setup and run hours with their range, every other rung with its variance, the variance drivers, and the toolpath check where the CAM path ran. Any `cost_down_proposals` from the geometry estimate sit there too, internal only.

An operation record is also kept with the quote, with fields defined in `reference/hours-ladder.md`. It lets a customer counter be re-priced without reopening anything, and lets the estimate later be compared with the job's actuals.